**Decision guide: interpreting what the Claude Tag workspace data source returns**

These cases apply to `anthropic_beta_claude_tag_slack_workspace`, a data source in the Anthropic Terraform provider that reads a connected Slack workspace.

**If `updated_at` is later than on your last read,** read the workspace again before concluding anything. The value is the time Claude Tag's record of the workspace last changed. Each setting change moves it, but so can a change to something that no response holds.

**If you want to know whether a Bundle was attached or detached,** do not rely on `updated_at`. Neither action moves it by itself.

**If you need a time that stays fixed,** use `created_at`. It records when the workspace was set up, by whichever route, and does not change while `id` is unchanged.

**If `settings` lacks a value that the organization's Slack defaults set,** check `include_inherited`. When it is `false` or omitted, `settings` shows only what the workspace stores. When it is `true`, `settings` shows what applies after those defaults are counted, and each member of `sources` names the level that its value comes from.

**If `reply_mode` is null,** the meaning depends on the object. On a workspace it is always null. On a channel, null means the channel has not stored one yet, so Claude follows the reply mode chosen in Slack, if any, and otherwise `automatic`. A channel's stored reply mode can later be changed, but it can never be cleared.